A computational biologist learns that the dataset her project depended on is too noisy to answer her question. She has explained the setback to Claude and wants a structured way forward.

The "Troubleshoot a Problem" workflow of the scientific-problem-selection skill, in the bio-research plugin of Anthropic's anthropics/knowledge-work-plugins repository, guides users through troubleshooting with four modules, listed in this order. Skill 5, Decision Tree Navigation, plans decision points and moves between execution and strategic thinking. Skill 4, Parameter Strategy, fixes one parameter at a time and lets the others float. Skill 6, Adversity Response, frames problems as opportunities for growth. Skill 7, Problem Inversion, offers strategies for navigating around obstacles.

Skill 4 also appears in the skill's workflow for pitching new ideas, where it determines what to fix and what to keep flexible.